A library systems administrator was cataloguing the add-ons staff used with Claude and needed the exact name of every action the scholarly search add-on offered.

The OpenAlex connector for Claude, which gives Claude access to the OpenAlex index of scholarly research, lists 14 tools on its Claude marketplace page:

```
analyze_works
claim_author_profile
find_candidate_works
get_entity
get_my_account
get_work
group_works
list_citations
list_my_curations
read_docs
resolve_references
search_entities
search_works
submit_curations
```

Two names begin with `search_`, three with `get_` and two with `list_`. The remaining seven are `analyze_works`, `claim_author_profile`, `find_candidate_works`, `group_works`, `read_docs`, `resolve_references` and `submit_curations`. The administrator can copy all 14 into her inventory under the OpenAlex entry.